**Q: If I have Claude Tag write my weekly recap on Fridays, does it go straight to my manager? I'd want to read it first.**

It goes to nobody but you. With a Friday recap routine in your direct message (DM) with Claude Tag, Claude drafts the week's recap as a note, also called an artifact, inside the DM. Claude does not send it. Whether to forward the recap, and to whom, is your decision.

To start, tell Claude once in the DM when to post the recap and what to include; that instruction is the routine. Claude draws on your own calendar, email and documents, and only you can read the DM where the draft appears.